**Sixty seconds for the AWS credential chain**

By default, Claude Code gives the AWS default credential provider chain 60 seconds to return credentials. If nothing arrives in that time, it abandons the lookup and the request fails on the local machine. Amazon Bedrock, Claude Platform on AWS and the Mantle endpoint never receive the call. This timeout is one cause of the broader failure to load cloud credentials, and v2.1.267 and later report it as `Could not load AWS credentials · AWS default-chain credential resolve timed out`.